The Code with Claude session on Manager 11, a football management game, is billed as "the honest story" of how one founder used AI to build a complex, living game from vision to shipped product. That founder is Rye Smith of Spruik Co. According to its description, the session covers three subjects: the UI/UX (user interface and user experience) decisions, the technical engine underneath the game, and what building with Claude feels like day to day.